**Q: Once I change my colors through the Small Business plugin, last month's reports get the new look too, don't they? And will I have to sit through onboarding again?**

Neither happens. Anthropic's brand-style skill tells Claude not to restyle old deliverables. The change applies from that point on, and Claude is never to claim that past documents were updated, so last month's reports keep the look they had. As for onboarding, the skill tells Claude not to re-run the whole interview, because brand-style changes look and delivery and nothing else. In the skill's words, an owner who says "update my brand" is "not signing up for onboarding again."